On her first week at an events agency, a contractor inherits a web app with Zoom meetings built in and is asked to change how the meeting window looks. A colleague has pasted some advice, but she cannot tell whether it applies to this app.

The Zoom plugin, a partner-built Claude plugin in anthropics/knowledge-work-plugins, has a reference on Component View UI customization that says where to start: confirm the view type. The Zoom Meeting SDK for Web has two, and the available customization options differ between them.

She can tell which one she has from the calls in the code. Component View, delivered through npm, uses `ZoomMtgEmbedded.createClient()`. Client View, delivered through a CDN, uses calls of the form `ZoomMtg.*`. Once she knows which appears in her project, she can look at the options for that view.